**Q: One of our organization webhooks on the Claude API is disabled, but `disabled_reason` is just `""`. Shouldn't it say why?**

It only says why in one case. For organization webhook endpoints, a beta feature listed with `GET /v1/organizations/webhooks`, the `disabled_reason` field explains why Anthropic disabled the endpoint automatically. The field is an empty string in the two other cases: when the endpoint is enabled, and when you disabled it yourself. So a `state` of `"disabled"` together with an empty `disabled_reason` points to the endpoint having been disabled on your side. It also means an empty `disabled_reason` can't tell you that an endpoint is active, so read `state` for that.